**Duplicate projects and scheduled tasks after a Claude Desktop update**

A user who had no sessions, only projects, scheduled tasks, or instructions, may see duplicates after updating a device that had already migrated to the Enterprise Admin Console. If they recreated a project or scheduled task in the meantime, both copies show up, and a migrated task that was on runs alongside its replacement. That migrated task may be on **Auto** mode, which is prevented when `autoModeEnabled` is `false` at the time of the update. This catch-up needs automatic import on, and it came with Claude Desktop 5.1231.0 for devices that migrated before that release.